Mei supports the build infrastructure at a game studio. Her script hands every coding session a fresh GitHub token, yet Claude's `gh` commands can't get access to github.com. She has regenerated the token twice and is about to widen its permissions.

Mei runs a Claude Code self-hosted environment, the public beta on Team and Enterprise plans that runs cloud sessions on her own runners, and those runners sit behind a self-hosted Agent Proxy. The usual pattern for an image that includes the GitHub CLI is to have the wrapper script mint a short-lived, least-scoped `GH_TOKEN` per session. The Agent Proxy is the exception to that pattern: behind a self-hosted Agent Proxy, a `GH_TOKEN` in the session doesn't give `gh` access to github.com. A newer or broader token won't change the result, so Mei should leave the scope narrow and look at how credentials work behind the Agent Proxy.